**Running tools on the host for the Linear agent**

Tools for the agent behind the Linear × Claude Managed Agents bridge can be executed on the host side. A pair of events makes this work: `agent.custom_tool_use` for the tool use and `user.custom_tool_result` for its result. Like the other optional additions in this anthropics/claude-quickstarts project, it is something the user chooses after the basic bridge runs. The project's CLAUDE.md lists host-side execution under the name Custom tools.